**Q: If Claude in Excel runs on our Amazon Bedrock or Vertex AI account, can Anthropic read our prompts or train on them?**

A: No on both counts. When Claude's Office add-ins use Amazon Bedrock or Google Cloud Vertex AI, whether directly or through an LLM gateway, Anthropic has no access to your AWS or Google instance, including the prompts and outputs it contains. Anthropic does not train generative models on that content or use it for other purposes. It collects information in accordance with that platform's terms, consistent with its arrangements with customers.

Anthropic can still access metadata, such as tool use and token counts, and it uses that metadata for analytics and product improvement. Microsoft Foundry is handled under a different arrangement, so these statements cover Bedrock and Vertex AI only.